**Q: I've wired up plenty of integrations. Am I right that the freee plugin for Claude has tools named for get, post, put, patch and delete, rather than just a get?**

That's correct. The freee plugin's listing in the Claude marketplace shows six tools that share the `freee_api_` prefix:

```
freee_api_get
freee_api_post
freee_api_put
freee_api_patch
freee_api_delete
freee_api_list_paths
```

The five you named are all present, and `freee_api_list_paths` is the sixth. Together they account for six of the plugin's 13 listed tools; the other seven, such as `freee_auth_status` and `freee_list_companies`, start with `freee_` but lack the `api_` part. The listing cautions that Anthropic cannot verify that a developer's tools won't change.